**We run Claude Code on Bedrock and watch token use closely. Did the late March 2026 releases do anything to lower it?**

Claude Code 2.1.86 (March 27, 2026) made three relevant changes. The Read tool moved to a compact line-number format and began deduplicating unchanged re-reads, which reduced token usage. Files mentioned with `@` in a prompt also cost fewer tokens, because their raw string content was no longer JSON-escaped.

The third change applied to your setup in particular. For Bedrock, Vertex and Foundry users, 2.1.86 improved the prompt cache hit rate by removing dynamic content from tool descriptions. Check with `claude --version` that your team runs 2.1.86 or later to have all three.